**Tracking accuracy between eval runs**

Between runs of its evaluation suite, Anthropic's data team uses an online proxy for accuracy: how often users react with 👎 or reply with a correction, broken out by domain. The team calls this view correctness. A second view, adoption, shows by surface and domain the share of queries that go through the governed data layer instead of ad hoc SQL. Both are fed by the events logged for each question handled by Claude Tag, the company's data agent in Slack, as reported on August 13, 2026.